Joining all the text of a Claude API reply into one Ruby String requires picking out the text blocks first. In the Anthropic Ruby SDK, a block announces what it is with a Symbol, so the filter has to compare Symbol with Symbol: `:text` for an answer block, `:thinking` for a reasoning block. Writing `"text"` in quotes is the mistake to avoid. The method that supplies the Symbol is `.type`, available on every entry of `message.content`.

```ruby
answer = message.content
  .select { |block| block.type == :text }
  .map { |block| block.text }
  .join
```